`ANTHROPIC_WORKSPACE_ID` and the `--workspace-id` flag should stay unset when the `ant` CLI is used with Claude Models on Google Cloud (Anthropic managed). The CLI still sends that value as an `anthropic-workspace-id` header, and requests to this offering must not carry that header. The workspace is set with `--google-cloud-workspace-id` or `ANTHROPIC_GOOGLE_CLOUD_WORKSPACE_ID` instead.